For a quarterly slide, an industry analyst needs three short lines on what a software tooling company gained by adopting an outside vendor's AI models. Anthropic's customer story on GitLab, a platform for software development, deployment and security, lists three results. First, several Claude-powered features were implemented across the GitLab platform. Second, Claude delivered high-context and accurate code generation for users; the models that GitLab chose for its AI-powered Duo features were Claude 3 models. Third, Claude accelerated the development and deployment of AI features for GitLab's own engineering team. The analyst can therefore show one result about the product, one about its users and one about internal engineers, and should attribute all three to Anthropic's customer story.